A developer whose repository has its git remote on gitlab.com or bitbucket.org may try the GitHub Action quick setup in Claude Code and see a notice, after which the command quits without beginning setup. That is the expected behavior of `/install-github-app`, which supports github.com repositories and no others. Teams on GitLab who want Claude Code in their pipelines use Claude Code GitLab CI/CD instead.